**I have 25 user IDs to check against Compliance API user preferences. One request? And does the ID filter combine with the "show everyone" option?**

The `user_ids[]` filter takes 10 IDs at most, so 25 people means three batches. It does combine with `include_unset=true`, the option that lists all current members and puts `null` wherever a value is unset or withheld. The filter narrows that full list just as it narrows the default one.

```bash
curl --fail-with-body -sS -G \
  "https://api.anthropic.com/v1/compliance/organizations/91012d09-e48b-438e-a489-1bebfd8fa6f9/user_preferences" \
  -H "x-api-key: $ANTHROPIC_COMPLIANCE_ACCESS_KEY" \
  -H "anthropic-version: 2026-10-21" \
  --data-urlencode "include_unset=true" \
  --data-urlencode "user_ids[]=user_01WxYzAbCdEfGhJkMnPqRsTu"
```

Without `include_unset=true`, only the requested members with at least one set, non-withheld value appear. The endpoint is in beta for Claude Enterprise organizations and needs `read:compliance_user_data`.